Producing a project update involves both writing it and publishing it. One skill available to Claude Code users through Atlassian MCP, the Claude marketplace plugin for Atlassian Cloud products including Jira, Confluence and Compass, handles the two steps of creating and publishing such updates. That skill goes by this name:

```
/generate-status-report
```